An omitted `thinking` parameter has no single meaning across Opus versions in the Claude API. For Claude Opus 4.7 and Claude Opus 4.8, a request without it produces no thinking. For Claude Opus 5, the same request runs adaptive thinking, because thinking is on by default there. In the Anthropic Ruby SDK, leaving the argument out on Claude Opus 5 is equivalent to passing this to `client.messages.create`:

```ruby
thinking: { type: "adaptive" }
```